An IT administrator at a publishing house, Viktor, is setting up a Zoom app for a colleague's tool that collects meeting recaps, recorded transcripts and saved assistant conversations. He has to decide which permissions to grant it.

The AI Companion Integration guide in the Zoom plugin for Claude (partner-built, in anthropics/knowledge-work-plugins) lists three required scopes, the permissions an app is given over Zoom data. `meeting:read:admin` reads meeting data, summaries included. `recording:read:admin` gives access to recordings and transcripts. `user:read:admin` reads user data for archives.

Each matches one part of the tool: the first serves the recaps, the second the transcripts that come through the Cloud Recording API, and the third the AI Companion conversation archives. For meeting summaries, the guide also names a Server-to-Server OAuth app with admin scopes as a prerequisite.